**Month-end walkthrough: why tagged totals fall short of total spend**

An analyst at a Claude Enterprise organization closes the month by charging Claude spend to cost centers. The organization uses project tags, labels such as `cost_code` set to `CC-4410` on claude.ai projects, applied through the Admin API (in beta for eligible organizations).

She opens the spend by project or tag page under **Organization settings** in claude.ai, at `https://claude.ai/admin-settings/usage/projects`, and groups by the `cost_code` tag key. The totals for `CC-4410` and `CC-2075` add up to less than the month's spend. She checks the possible reasons one by one.

1. **Usage outside projects.** Some usage has no project, and a project's tags cover only what happens inside it, in some Claude products but not all.
2. **Late tagging.** The Hiring plans project was tagged on the 9th, though work began on the 2nd. Reports count a tag from the time it's set, so the first week isn't charged to `CC-2075`. She asks that future projects be tagged before anyone starts.
3. **Reporting delay.** One tag was set that morning. Changes can need some hours to show up, so she plans a second look.
4. **An upgrade.** Contract review, a classic project, was upgraded to the new projects experience mid-month. New work now runs in the upgraded project, which has a separate ID that the tagging system has to account for.

Her last comparison is with a report that the company's own systems pull by project tag. The claude.ai page counts tags on chats and sessions in its totals, so the in-house report must be set up to include those tags too before the two can be compared.